A usage audit in Claude Console shows where an application still calls deprecated Claude models, which are models that work but have been assigned a retirement date. It takes three steps. Open the Usage page at platform.claude.com/spending/api-usage, click **Export**, and review the downloaded CSV, which breaks usage down by API key and model. The results help a team prioritize updates to newer models before the retirement date.